Warehouse staff scan damaged parcels, and a handheld app asks Claude whether each one should be restocked, repaired or discarded. The verdict is a single word, but Claude sometimes follows it with several paragraphs of justification while a worker stands waiting.

The Claude API's `max_tokens` parameter suits this case. It places a hard ceiling on the length of the generated response, so an overly long output cannot run on.

The ceiling is a blunt tool. Once the response reaches `max_tokens` tokens, the API cuts it off wherever it happens to be, perhaps partway through a sentence or even a word, and the app might need post-processing to tidy the ending. That cost is small here because the verdict comes first. The technique is usually most appropriate for this kind of output: multiple-choice or short-answer responses with the answer right at the beginning.